**Why bother escaping and labeling if my code already gates payments?**

*Claude API, async tools. Payments need a recorded approval and payees come from my own list. More hardening feels redundant.*

Your checks do hold, because tool output can't get past them. What injected text can still change is Claude's choice within those limits: which approved step it runs, which listed value it uses, and when it acts. An email in a tool result could, for instance, try to steer Claude toward a different payee on your list.

Three practices address that. Treat all tool output as untrusted and keep it in `tool_result` blocks, have your code state where third-party text came from, and escape its angle brackets unless Claude must see the text exactly. These lower the remaining risk but don't remove it.